One row per document and one column per question: that is the layout of the review table a user receives after asking an identical set of questions across a group of contracts or filings. This way of reviewing documents at scale from within Claude is a feature of the Clio plugin, which requires Clio Work.